The `stream_idle_timeout` option controls how much silence the Anthropic Ruby SDK tolerates on a stream that is already under way. Its default is 5 minutes without data, after which the stream fails. It takes a number of seconds, or `nil` to remove the limit, and it can go on the client or in `request_options`. The separate `timeout` option also affects streams: when set in either place, it ends any stream that runs longer than its value.

```ruby
# Fail after 60 seconds with no data
anthropic = Anthropic::Client.new(stream_idle_timeout: 60)

# No idle limit
patient = Anthropic::Client.new(stream_idle_timeout: nil)
```